**Stepping down and emeritus status in MCP**

Stepping down is open to the holder of any role in the Model Context Protocol (MCP) project, for any reason. The person tells the WG Lead (working group lead), IG Facilitator (interest group facilitator), Maintainer or Core Maintainer they work with, hands over open work, and moves to emeritus status. Emeritus role-holders keep their recognition in `MAINTAINERS.md` and release notes, and they hold no duties or privileges.